# Questions and answers: Anthropic Java SDK API additions, July to September 2026

**When did `claude-opus-5` arrive, and did the 5-1 models come with it?**
The Anthropic Java SDK added `claude-opus-5` in 2.52.0 (2026-07-24). Support for `claude-fable-5-1` and `claude-mythos-5-1` came separately, in 2.60.0 (2026-09-01).

**Which releases concerned changing tools during a conversation?**
Two did. Tool addition/removal blocks and `tool_change` events were part of 2.52.0, and 2.53.0 (2026-08-07) added the `mid-conversation-tool-changes-2026-07-01` beta.

**What did 2.52.0 change for fallbacks?**
It expanded the client-side fallback credit token types and added a default option for server-side fallbacks.

**Was the `updates` thinking display mode generally available?**
No. Release 2.58.0 (2026-08-26) added it as a beta.

**What else was in 2.53.0?**
It added support for session budgets, the advisor tool, pinned inference location and skills auto-loading from GitHub. When setting a Managed Agents budget, give the amount in cents: "500" is $5.

**Which version is needed to configure web search for Managed Agents?**
Version 2.57.0 (2026-08-19) added that config, along with self-hosted sandbox memory.

**How did organization-level support build up?**
Organization API endpoints were first supported in 2.58.0. The 2.60.0 release followed with organization compliance settings in the Admin API and with pagination for the organization rate limit list endpoints. Three days later, 2.61.0 (2026-09-04) extended usage reports with Claude Tag category and user breakdowns.